A caption generator for photo agencies charges assignment work to the agency but gives each photographer a free practice area. The database holds a user profile for every photographer and one linked profile for the agency. Which ID goes on a call?

Under Linked billing (beta, Claude API), the payer decides. A request that the customer pays for sends the customer's profile ID. A request that the operator, the company running the app, pays for can keep sending the person's own profile ID. With the Python SDK:

```python
import anthropic

client = anthropic.Anthropic()

def caption(text, agency_pays, agency_profile, photographer_profile):
    return client.beta.messages.create(
        model="claude-opus-5-6",
        max_tokens=1024,
        messages=[{"role": "user", "content": text}],
        betas=["user-profiles-billing-2026-10-01"],
        user_profile_id=agency_profile if agency_pays else photographer_profile,
        billing_policy={
            "type": "billing_policy",
            "bill_to": "user_profile" if agency_pays else "self",
        },
    )
```

Sending `billing_policy` requires the beta header. If Anthropic has limited the operator's organization to billing customers, self-paid requests are refused with `linked_billing_required`.